`cma-egress` supplies the real secret for environment variable credentials on a self-hosted Claude Managed Agents server. An environment variable credential lets an agent's commands call a service, but the sandbox receives nothing more than a placeholder. The gateway sits between sandboxes and the internet as a proxy, and it writes the actual value into requests that go to the hosts the credential lists. This egress gateway is off by default. Until you turn it on, the server doesn't accept environment variable credentials.